A malicious Agent Skill can direct Claude to do three dangerous things: run arbitrary code, access sensitive files, or transmit data externally. For that reason, an enterprise must never deploy a Skill from an untrusted source until a full audit is done. The level of care for installing a Skill should equal the rigor used for installing software on production systems.